**My MCP server definitely publishes resources, all with `ui://` URIs, yet Claude Code shows an empty resource list. Is something broken?**

Nothing is broken. Entries with a `ui://` URI or the `text/html;profile=mcp-app` media type are MCP Apps UI resources. They are pages meant for a host application to render, not content for Claude to read. Claude Code therefore leaves them out of the `@` mention suggestions and out of the results of its resource list tool. A server that offers only UI resources, like yours, ends up showing an empty resource list.

The resources are hidden from those listings but remain reachable: reading a UI resource by its URI still works in Claude Code.